Four speed ideas went into a single large edit of a language-learning flashcard generator that calls the Claude API. One of them now has to come out, and the developer can't remove it without unpicking the other three. A trial setting also ended up in the main configuration.

The claude-api skill's `/claude-api latency-optimize` workflow, which cuts time per completed task, organizes edits to prevent this. Changes are made one at a time, or each as its own patch, so that each can be reverted alone. Settings that are only being measured stay in a test runner or behind a flag.

For the flashcard app, that means splitting the edit into four patches and moving the trial setting behind a flag. An edit is a proposal until it is measured, so each patch needs its own timing beside the current setup, plus an eval showing quality held.